It's simpler to finalize a Sign in with Claude app's addresses before publishing than after. At publishing time, only the homepage's domain needs proof, so a redirect URI may sit on another domain, such as an authentication vendor's. Afterward, a new redirect URI generally has to be on a proven domain, and address changes can trigger a review and restrict sign-in. The pre-publication check for this beta service therefore covers two items: a final homepage hostname and a complete set of registered redirect URIs.